The value `"active"` is what signals that Anthropic approved an end customer, meaning a vendor's own customer, for zero data retention (ZDR). To find it in a user profile retrieved from the Claude API, descend from `programs` into `efs`, then `features`, then `data_retention_exemption`, and read `status`. The full path is `programs.efs.features.data_retention_exemption.status`.

```json
{"programs": {"efs": {"features": {"data_retention_exemption": {"status": "active"}}}}}
```